`inference.credentials.assertion.forward_metadata` lists session metadata keys whose values a self-hosted Claude Managed Agents server sends to the assertion callback, the HTTP endpoint that returns a signed assertion for model gateway credentials. The values arrive as `session.metadata` in the request body. The setting has no default and applies only with `inference.credentials.supplier: oauth_exchange`. Each value is whatever the API caller wrote, so check it against your own records.